**Checking whether a model ID appears anywhere in the list**

To confirm that a configured model ID is among the listed models, a PHP script has to examine all items, not just the ones on the current page. List calls in the Claude API PHP SDK hand back a page, and looping over that page as is produces pages rather than models. `getItems()` would cover the current page alone. The method that fetches everything is `pagingEachItem()`.

```php
$found = false;
foreach ($client->models->list()->pagingEachItem() as $model) {
    if ($model->id === 'claude-opus-5-6') {
        $found = true;
    }
}
```